CodeRabbit tried other approaches before it adopted Claude for code review. According to Anthropic's case study, the company started from the observation that traditional code review tools weren't keeping pace with modern development velocity. It experimented with rule-based systems and with basic machine learning models. From those experiments CodeRabbit concluded that it needed an AI solution that could truly understand code semantics, programming patterns and developer intent.